`cache_control: { type: "ephemeral" }` belongs on the last block of the `system_:` array when a system prompt should be cached through the Anthropic Ruby SDK. Here `system_:` is the system prompt parameter of `client.messages.create`, and it holds text blocks. With a single block, as in this Claude Opus 5.6 request, that block is also the last one and carries the marker.

```ruby
message = client.messages.create(
  model: :"claude-opus-5-6",
  max_tokens: 16000,
  system_: [
    { type: "text", text: long_system_prompt, cache_control: { type: "ephemeral" } }
  ],
  messages: [{ role: "user", content: "Summarize the key points" }]
)
```